**We split our tool catalog across requests to stay under the strict tool limit on Claude Sonnet 5.5. How many fit in one request on Claude Sonnet 5.6?**

A single request to Claude Sonnet 5.6 can have 256 strict tools, meaning tools defined for strict tool use. On Claude Sonnet 5.5 the limit is 20. The increase is part of the higher schema complexity limits on Claude Sonnet 5.6, so a catalog of 256 or fewer strict tools no longer needs splitting because of the count.

Review the schemas when you merge them. With strict tool use, Claude Sonnet 5.6 returns a 400 error for most keywords that aren't part of JSON Schema, such as `nullable`, even if Claude Sonnet 5.5 accepts them.